Late on a Thursday, a freelance .NET developer is sketching out a web app for a client. It needs user sign-in, access tokens that are handled properly, and a backend that sits between the browser and the APIs. He wonders whether one Claude Code plugin spans all of those concerns or whether he will need to piece together several.

Duende Agent Skills, a plugin for Claude Code, lists each of these areas in its scope. According to its marketplace listing, it covers OAuth/OIDC protocols, IdentityServer, token management, ASP.NET Core authentication and authorization, BFF patterns, and secure identity architecture. Sign-in maps to OAuth/OIDC and ASP.NET Core authentication, his token questions map to token management, and the backend-in-the-middle design maps to BFF patterns. He can install duende-skills from the Claude plugin marketplace and use its skills and agents across those topics.